**I just got a warning about remaining messages in Claude for Education. Isn't the university plan unlimited? If not, what's the number?**

It isn't unlimited. A university-sponsored Claude for Education account gives you more messages per day than individual plans, but a usage limit still applies. That limit varies, because it depends on how long your messages are, what files you attach and how long the conversation has become. Claude shows warning messages before you hit the limit, so the notice you saw means you're approaching it. The first warning is a good time to look at Claude's usage tips.